Over a weekend, a home brewer who codes a little wants to try letting Claude do his recipe arithmetic through a script of his own. Nobody else will use it, and he may discard it on Monday.

For a personal prototype, the decision matrix in Anthropic's `build-mcp-server` skill (`mcp-server-dev` plugin) recommends a local stdio Model Context Protocol (MCP) server, which is a script launched via `npx` or `uvx` on his machine. The tool pattern is listed as "Whatever's fastest".

A warning comes with it: the skill does not recommend local stdio for distribution. Users need the right runtime, updates can't be pushed, and the only distribution channel is Claude Code plugins. If his brewing club later asks for a copy, the upgrade path that the skill flags is MCPB, a local server packaged with its runtime.